**Two Go packages both end in `/bedrock`. Which one do I `go get` for Claude?**

The Anthropic one. Amazon Bedrock support in the Anthropic Go SDK is installed with:

```bash
go get github.com/anthropics/anthropic-sdk-go/bedrock
```

The other package is AWS's own Bedrock client. Anthropic's example that lists available models needs it in addition to the Anthropic package:

```bash
go get github.com/aws/aws-sdk-go-v2/service/bedrock
```

If you call Claude models numbered 4.6 or lower on the `bedrock-runtime` endpoint, pin your Anthropic SDK version so that a later install doesn't upgrade it. The latest SDK version sends API version `2026-10-21` by default, these models don't support it on Bedrock, and such requests can return a 400 error.